**The Anthropic hosts that the self-hosted Agent Proxy allows by default are read-only for sessions, aren't they?**

Only some are. The `claude.com/docs`, `claude.com/blog`, and `claude.com/resources/articles` paths are limited to `GET` and `HEAD` over HTTPS. Requests to the Artifact host (`*.frame.claudeusercontent.com`) and to `code.claude.com` have no such limit by default, and they can carry a body.

To narrow one of these hosts behind Claude Code's self-hosted Agent Proxy (beta), add a domain entry to a Claude Tag bundle that limits the host's methods or paths. Sessions that the bundle applies to then get only what your bundles allow for that host.